**Q: The SingleStore plugin for Claude Code has a "Verified" label in the marketplace. I take that to be about who the developer is. Have I got that right?**

Yes. In the Claude plugin marketplace, Verified is a developer tier, and the listing explains it this way: "Verified plugins come from developers whose identity Anthropic has verified." The SingleStore plugin for Claude Code sits in that tier, and its maker is SingleStore. So the label tells you that Anthropic has verified the identity of the developer behind the plugin. That definition speaks to the developer's identity, which is how you read it.